# Questions and answers: API keys in Claude Code

**I set `ANTHROPIC_API_KEY`. Why does Claude Code say "Not authenticated"?**

Three causes are common. The key may have been exported in a different shell from the one running Claude Code. Claude Code may not have been told to trust the key yet. Or the key is a Console key and your organization requires SSO login instead.

**How do I rule out the shell problem?**

Print the variable in the terminal where you start Claude Code:

```bash
echo $ANTHROPIC_API_KEY
```

If the key does not appear, it was not exported in this shell.

**What does trusting the key involve?**

The first time the key is used, Claude Code prompts you to approve it. That prompt comes once.

**I also have an OAuth session. Which credential wins?**

The key in `ANTHROPIC_API_KEY` takes precedence over any OAuth session, but only after you have approved it at that first-use prompt. Before approval, the precedence does not apply.

**The variable is set and approved, and I am still not authenticated. What is left?**

Find out whether your organization requires SSO login. If it does, a Console key is not the way in, and you need to log in through SSO.

**What should I send to support if nothing works?**

Attach the diagnostic report printed by this command to your support ticket:

```bash
claude doctor
```

It has to be run from your normal shell. Do not run it from inside a Claude session.